A week after his university's Claude organizations were brought under one company-level console, Victor sees a caution symbol beside a credential labeled with the library's name and worries that it is broken.

It isn't. On the API keys page of the parent organization console at admin.claude.com, part of centralized management (in beta on Enterprise plans), the Organization column shows where a key came from. A key created in the parent console shows the parent organization's name. A key that was created from a child organization and works across every organization shows that child's name with a warning icon. Such keys keep working, and they are managed in the parent console too.

If the library no longer uses the key, Victor selects its actions menu, where he can disable, re-enable, or delete it.